**I fetched a `clls_` session by its ID from the Compliance API and only got timestamps and user info. Where's the conversation?**

It sits behind a different path. For local sessions (those run on Claude Enterprise users' machines), `GET /v1/compliance/apps/sessions/local/{session_id}` returns metadata for one session, and `GET /v1/compliance/apps/sessions/local` lists metadata for many. The transcript, meaning the prompts, responses, and tool calls and results, comes from `GET /v1/compliance/apps/sessions/local/{session_id}/messages`. Your Compliance Access Key needs the `read:compliance_user_data` scope for all three, so a key that worked for the first call can make this one.

```bash
curl --fail-with-body -sS \
  "https://api.anthropic.com/v1/compliance/apps/sessions/local/clls_01HxKpLmNoPqRsTuVwXyZaBc/messages" \
  -H "x-api-key: $ANTHROPIC_COMPLIANCE_ACCESS_KEY" \
  -H "anthropic-version: 2026-10-21"
```